# Three streaming-time symptoms compared in the Chat SDK × Claude Managed Agents quickstart

The research analyst in `managed-agents/chat-sdk` (anthropics/claude-quickstarts) follows each turn over an Anthropic event stream. Three symptoms show up during a turn, and they differ in cause and response.

| Symptom | Cause | Response |
|---|---|---|
| Replies arrive but never stream | The org has no session streaming enabled, so `event_start` never comes; or the SDK in `node_modules` is older than 0.109.0 and lacks knowledge of `event_deltas` | Check the org and the installed SDK version |
| "I lost my connection mid-research, but the work continues on the server" | The event stream dropped in the middle of the turn | Wait for the turn to finish, then reopen the chat from the sidebar |
| `Research run stopped early (retries_exhausted)` | Repeated model or sandbox errors, commonly model overload | Send the message again |

The first case is the mildest, as everything apart from streaming still works. The second and third call for opposite actions. After a dropped stream the research is still running, and a resend would queue a duplicate run. After `retries_exhausted` the run has stopped, the condition is transient, and resending is the fix.

For the third case, `session.error` lines in the server log say which errors occurred. That log is limited in what it records: event types, tool names and session IDs, with message content never included. The quickstart advises holding to that rule when adding logging and setting a retention policy on the log sink.